Elif, a build engineer, has three complaints about shell work in Claude Code. Commands she types herself run in a shell she didn't want, Claude sees less of a long successful build log than she'd like, and she can't easily tell which files a script touched.

Each complaint has its own setting:

- `defaultShell` chooses whether Bash or PowerShell runs the commands typed with the `!` prefix.
- `bashOutputMaxChars` sets how much of a successful command's output Claude receives inline.
- `bashEditDiffEnabled` records the files that changed while a Bash command ran, in every permission mode.

Their scopes differ. `defaultShell` and `bashOutputMaxChars` can go in any settings file, including the project's `.claude/settings.json`. `bashEditDiffEnabled` is limited to user or managed settings, so Elif puts that one in `~/.claude/settings.json` or asks her administrator to deploy it.